**Q: If I connect Claude to Filevine, I assume it gets to see everything in Filevine regardless of my own access level. Right?**

No, that assumption is mistaken. The Filevine API Connector relies on the Filevine API as its underlying interface, and Claude performs supported Filevine API operations while respecting the permissions and access available to the connected user. Two limits therefore apply. Claude can carry out only the API operations that the connector supports, and it works within whatever permissions belong to the person whose connection it is using. A user with narrower Filevine access gives Claude that same narrower access.